**Which server does the Email Marketing for GoHighLevel plugin connect to?**

It connects to mcp.makebox.ai. The Email Marketing for GoHighLevel plugin, a MakeBox plugin in the Claude marketplace, includes one connector, named Makebox Ghl, and its listing shows that connector pointing at that address. The connector appears under "What's included" along with the plugin's seven skills, which handle tasks such as writing campaign emails, scheduling them, managing templates and reading campaign results in GoHighLevel.